Jun connected Notion to his own claude.ai account months ago. Now, as an admin setting Claude up for his product team's Slack channels, he opens the list of services in Claude Tag and can't find his existing connection in it.

Its absence is expected. A Claude Tag connector authenticates the agent, not a person. The **Add a connector** dialog, opened with **Add** on the **Claude's connectors** tab, lists services that Claude can hold its own credential for. It doesn't list connectors that the organization or its members set up on claude.ai, so a connector on Jun's personal account never appears there.

For the channels, Jun selects Notion in the dialog and enters a credential from a dedicated account, which requires the **Owner** role or the **Claude Tag Admin** permission. His personal connector keeps working in his DMs with Claude.